Lena, a developer at a travel booking company, is building a small script that explains why Claude is on or off in Slack. She needs the full set of places the on-or-off value can come from so that her script handles each one.

The Anthropic Terraform provider lists them under `sources.enabled` in the `anthropic_beta_claude_tag_slack_workspace` resource. This read-only attribute gives the settings level that `enabled`, the Boolean for whether Claude is on, comes from. It has six nested attributes: `default`, `slack_channel`, `slack_default`, `slack_grid_channel`, `slack_parent_channel` and `slack_workspace`.

Some of them identify the level. `slack_channel` and `slack_parent_channel` each carry a `slack_channel_id` starting with `slch_`, `slack_workspace` carries a `slack_workspace_id` starting with `slws_`, and `slack_grid_channel` carries Slack's own identifiers under `slack`. `default` and `slack_default` list no fields. Lena writes one branch for each of the six.